# `create_enrollment_url` and `action_urls.create` for user profiles (Anthropic Python SDK)

`client.beta.user_profiles.create_enrollment_url(user_profile_id)` creates an enrollment URL for a user profile. It calls POST /v1/user_profiles/{user_profile_id}/enrollment_url and returns a `BetaUserProfileEnrollmentURL`. A separate beta method of the Anthropic Python SDK, `client.beta.user_profiles.action_urls.create(user_profile_id, **params)`, creates an action URL. It calls POST /v1/user_profiles/{user_profile_id}/action_urls and returns a `BetaUserProfileActionURL`. The first signature lists only the profile ID, while the second also takes request parameters as keyword arguments.

```python
# client is the SDK client
enrollment = client.beta.user_profiles.create_enrollment_url(user_profile_id)
action = client.beta.user_profiles.action_urls.create(user_profile_id, **params)
```